**Questions an Owner asks about MCP tunnel tokens in Claude Enterprise**

*Who can issue tokens for an MCP tunnel?*
Tokens come from an Owner, which means a person with either the Owner role or the Primary Owner role. That person creates them in claude.ai and picks each token's lifetime at creation.

*Why are there two kinds?*
They serve different parts of the tunnel stack, the software that your team deploys. The connect token belongs to the tunnel client, which uses it to connect to the tunnel and receive the tunnel's requests. The setup token belongs to the setup component, which uses it to add, view, and revoke the tunnel's certificate authorities (CAs).

*Which lifetimes can I pick?*
A connect token runs for 90, 180, or 365 days. A setup token runs for 1 day or 7 days.

*Can one token cover several tunnels?*
No. Every connect token and every setup token is valid for a single tunnel.

*How is a connect token renewed?*
You create a new one, and the team that runs the deployment replaces the old connect token with it.

*What should happen to a setup token once installation is finished?*
Revoke it. An install that is already running has no use for it.

*How many tokens can exist?*
Each tunnel holds up to 20 connect tokens and up to 20 setup tokens. Expiry doesn't free a slot, because a token stays in the count until it's revoked.

*How many tunnels might I be issuing tokens for?*
An organization can have 10 at most. Every tunnel that isn't archived is in that total, and so is each research preview tunnel in claude.ai. When the total is reached, claude.ai shows "Limit of 10 tunnels reached".